Take organizations A and B, which share a parent organization. A attaches an encryption key, and records of Anthropic staff viewing covered content may begin within A as a result. B gains nothing from A's action, because the effect is limited to the organization that attached the key. This limit applies whenever a customer-managed encryption key (CMEK) turns on Access Transparency.